On her second day as treasurer of a housing co-op, Ingrid opens the budget spreadsheet that her predecessor left behind. It has many tabs with cryptic names, and she cannot tell what to ask about first because she does not yet know what is in there.

Claude in Excel, which works from a sidebar inside the spreadsheet, has a good opening prompt for an inherited or unfamiliar workbook:

```
Walk me through this model. What's on each tab and how does everything tie together?
```

The prompt works well as a start because Claude reads every tab before responding. Ingrid gets a description of each sheet and the links between them, and Claude gains full context for whatever she asks next. After that reading, it also points out problems it noticed, such as duplicate entries or missing data.